**Export and import between computers** in Claude for Government produces a zip file of a member's Claude Desktop data, such as chats, Cowork tasks, files, projects, and memory. Administrators should know three things before turning the setting on. The zip file is not encrypted. Members choose where to save it. The file does not pass through the Claude for Government service.